A research-notebook app pours everything that Claude streams into a single text buffer, so separate parts of a reply run together. The developer wants one panel per part, in the same order as the finished response.

Content block events in a Claude Messages API stream (`"stream": true`) supply that structure. A content block is one item of the Message's `content` array, and each block has its own event sequence:

- a `content_block_start` event,
- any number of `content_block_delta` events, which update the block,
- a `content_block_stop` event.

Every block also has an `index`, which corresponds to its index in the final Message `content` array. The notebook can open a panel on `content_block_start`, route each delta to the panel with that `index`, and finalize the panel on `content_block_stop`. Some blocks have no deltas at all.